**Making SaaS products agent-ready**

A SaaS platform that builds its own infrastructure for connecting AI agents pulls engineers away from its core product, and keeping up with several AI providers means adapting constantly. Enterprises have a governance problem of their own: hundreds of agent connections spread across business units, along with a need for audit trails and access controls driven by policy. Both descriptions appear in Anthropic's case study on Workato, the company that helps SaaS platforms make their products agent-ready for thousands of customers.